**Decision Guide: Does spArxx.io Fit Your Situation?**

spArxx.io appears in the Claude marketplace (claude.com/marketplace/plugins/sparxx-io) as a connector for zero-knowledge blockchain timestamping. Its stated aim is to help creators "Prove you made it first." Four questions help determine whether it suits a given creator.

**Which AI do you work with?** The service can be used through Claude, and it is not limited to Claude. Any AI agent enabled for MCP, the open standard Claude uses for secure, authenticated tool access, can be the route for timestamping creative work on the blockchain.

**Do you want the file to stay as it is and stay with you?** spArxx.io says that it never uploads, watermarks or alters a file. Under what it calls a zero-knowledge design, the company receives only the file's cryptographic fingerprint, and what the file contains stays private to its owner.

**Do you expect an agent to handle everything alone?** That is not how the service is set up. An AI gains access to the tools once it is connected, yet the account behind that connection is still provisioned by a human. spArxx.io, which says that it is built for human creators, calls this requirement deliberate. Its reasoning is that the registration carries meaning only when a human stands behind it.

**What will each registration cost?** Timestamps made through an agent, which spArxx.io calls agentic timestamps, run at 20 spArks each. spArks are the platform's pricing unit, and 20 of them equal about $0.20. The company describes this as the lowest rate on its platform.